**Q: I figured preserved thinking only cares about the message history, so reordering my prompt setup or adding a tool mid-chat is harmless. Right?**

No. On Claude models with preserved thinking, such as Claude Fable 5.2, the API compares three parts of the request against what a replayed `thinking` block recorded: the top-level `system` prompt, the `tools` array and the `messages` array. A tool list that grows partway through a conversation or a re-rendered system prompt counts as an edit, just as a rewritten message does. Unless you have been given specific files or directories to review, scope the migration to every place your project builds those three parts, including each code path that touches them between two requests of the same conversation.